What separates a content operation from a campaign generator? One stated answer concerns what happens on later runs: the standing calendar is reopened instead of rebuilt, the owner is told its status (posts published, posts still queued, the date a gap begins), and an extension is offered. That claim is made by the Okonkwo Mechanical worked example, about a made-up HVAC company, which accompanies the social-content-engine skill in Anthropic's small-business plugin in the knowledge-work-plugins GitHub repository.